**Three tools ran in one turn. Do I stamp the elapsed time on all three results?**

Only on the last one. Anthropic's elapsed-time technique for agents on the Claude API, measured on Claude Opus 5.5, adds a whole-seconds clock to the end of the newest `user` message before every request. When that message carries tool results, the stamp goes at the end of the final tool result's text, after a blank line:

```text
(text of the last tool result)

[elapsed 252s]
```

The opening request is handled differently. There the stamp isn't appended to any tool output; it is a text block of its own that comes after the task.